**A conversation about approvals in a Claude Managed Agents client**

Two engineers are planning a Python client for a new Claude Managed Agents session created with `async_tools={"type": "enabled"}`, the setting that lets the agent continue while tool calls run.

**Mira:** A tool-use event comes in. How do I know what to do with it?

**Tomas:** Read `evaluated_permission`. On an `agent.custom_tool_use` event, `allow` means that you start the tool and `deny` means that you don't run it. The value `ask` can appear on any tool-use event, and it means that you must allow or deny the call.

**Mira:** So for `ask` on our `publish_post` custom tool, the editor clicks Approve and I publish?

**Tomas:** The click leads to this, where `call` is the tool-use event:

```python
client.beta.sessions.events.send(
    session.id,
    events=[{"type": "user.tool_confirmation", "tool_use_id": call.id, "result": "allow"}],
)
```

You still hold off after that. Start the custom tool when the server echoes your confirmation.

**Mira:** I wanted to collect five approvals and show the editor one screen.

**Tomas:** The fifth might not come. The server can hold a call back until you have answered others, so waiting for more calls before you reply can leave both sides waiting. Answer what you have.

**Mira:** Must I at least answer the oldest call first, or wait until the session stops running?

**Tomas:** Neither. Any order is accepted, and answers can go in while the session is `running`. Also remember that an approval holds only its own call. The agent carries on with other work while the editor decides, so if everything had to stop during a decision, we would leave async tools off.